# Exercises: connector text in remote session transcripts

Background: in some organizations, Claude can pass connector text through a file instead of writing it into the conversation. In a remote (cloud) session transcript from the Compliance API for Claude Enterprise, that text normally shows up as extra `text` entries at the end of the `tool_result` block. Local session transcripts have no such entries.

**1.** A `tool_use` input holds `sha256:<hash>:<path>` where a long text argument would be. Where is the text?

*Answer:* At the end of the tool result, under the line `[Text from file sha256:<hash>:<path>]`, with one entry for each reference. Searching inputs alone would miss it, so both inputs and results must be scanned.

**2.** The reference is there, but no entry follows. Give possible reasons.

*Answer:* The call was denied, the user stopped Claude while it was running, the text was edited before it was sent, or the session ran on a self-hosted runner pool. The reference may also be a file upload or attachment, which never gets an entry.

**3.** A result shows a path and a short preview, then an entry headed `[Text from file <path>]`. What is it, and can it be verified?

*Answer:* It is a connector result that was saved to a file, and there can be one or more such entries. Saved text has no hash to check. The entries can be missing, for instance when the result was too long to show in the conversation.

**4.** How is sent text confirmed as genuine?

*Answer:* A tool can return text that imitates an entry. Take an untruncated entry, compute SHA-256 over the UTF-8 text after its first line, and compare it with the hash in `input`. Entries stop at 10,000 bytes by default, and `tool_result_max_bytes=-1` returns more. Chat messages use `tool_result_max_chars`, with a default of 10,000 characters.